**One question, thirty files to read: can the agent delegate?**

*My Claude Managed Agents agent answers questions singly, but some need lots of files read. Must it read everything alone?*

It can share the reading. In Claude Managed Agents (beta), when one question needs many sources or files read, the agent may delegate that reading to copies of itself through a `self` roster entry. Disable dynamic workflows and leave any sentence about starting a workflow run out of the `system` prompt. In the Python SDK, pass this to `client.beta.agents.create`:

```python
multiagent={"type": "multiagent_20261001",
            "subagents": {"type": "enabled", "predefined_agents": [{"type": "self"}]},
            "workflows": {"type": "disabled"}},
```

Workflows stay on only for a question that spans hundreds of documents, so thirty files calls for the disabled setting.